`sendVideoFrame`, the Zoom Video SDK for Windows method for sending a custom frame, has argument rules spelled out in the Zoom plugin's Send Raw Video example (anthropics/knowledge-work-plugins). According to that example, `uBuffer` and `vBuffer` can be `nullptr` when the frame is NV12. `frameLength` means the size of the Y plane, width × height, and `rotation` accepts 0, 90, 180 or 270.

```cpp
ZoomVideoSDKErrors sendVideoFrame(
    char* frameBuffer,     // Y plane or full frame
    char* uBuffer,         // U plane (can be nullptr for NV12)
    char* vBuffer,         // V plane (can be nullptr for NV12)
    int width,             // Frame width
    int height,            // Frame height
    int frameLength,       // Y plane size (width * height)
    int rotation           // 0, 90, 180, 270
);
```